**Where mcp-builder covers naming, formats and transports**

Choosing between streamable HTTP and stdio as a transport, or between JSON and Markdown as a response format, are decisions that arise when building a Model Context Protocol (MCP) server. So are how to name the server and its tools, how to paginate, and which standards to follow for security and error handling. All five topics are treated in one document, the MCP Best Practices guide that accompanies Anthropic's mcp-builder skill in the anthropics/skills repository on GitHub.